# Decision guide: working out what kind of control an entry describes

Security controls in Anthropic's Compliance API are automatic, manual or information-only. The response of `GET /v1/compliance/organizations/{organization_id}/security_posture` has no field for this, so the kind must be inferred from `status`, and in one case from `current_value`.

| `status` | Kind | What it tells you | `rating` |
| --- | --- | --- | --- |
| `attested_completed` | manual | A Completed (`completed`) attestation is in effect | `passed` |
| `attested_accepted_risk` | manual | An Accepted risk (`accepted_risk`) attestation is in effect | `passed` |
| `not_attested` | manual | No attestation is in effect | `not_attested` |
| `attestation_not_enabled` | manual | Nobody is able to attest | `not_attested` |
| `descriptive` | information-only | Reported without a rating | `descriptive` |

The Security posture page labels `attestation_not_enabled` as Descriptive even though the API rates it `not_attested`. An information-only control never shows an attestation, whatever value was saved.

The statuses `passed`, `matches_profile`, `exceeds_baseline`, `failed_check_accepted_risk` and `review` occur only on automatic controls.

**If the status is `failed`,** the control may be automatic or manual. A `null` `current_value` marks it as manual. A manual control gets this status from an in-effect attestation with the value Failed (`control_failed`), which the response never displays, so its `attestation` field is `null`. The same hidden attestation turns an automatic control with a passing check to `failed` in both status and rating. On an automatic control whose check fails, it leaves the check's status in place, rated `failed`.

**If the status is `not_applicable` or `not_evaluated`,** the status says nothing about the kind, since any control can have either. The first means that the control does not apply to the organization. The second means that a setting could not be read: either the control's own setting or one that decides whether the control applies. Both are rated `descriptive`.